Token spend and latency of Messages API requests can be followed through traces when Claude is used through Google's managed offering, and the choice of model makes no difference to availability. A trace is the full record of one request through a system. Only the Messages API is listed with this support, so Managed Agents sessions fall outside the listed coverage. These are the terms of OpenTelemetry tracing on Claude Models on Google Cloud (Google managed).